**Questions and Answers about Richpanel and Its Claude Connector**

*How does Richpanel say it differs from older support software?*
Richpanel presents itself as a new way to run support. Instead of a legacy ticketing system with AI bolted on, it offers a team of AI agents together with the helpdesk they work in. By its own description it is one of the fastest-growing choices for AI customer support.

*Beyond answering order questions, what else do customers do with it?*
Richpanel names three further uses: supporting multiple brands and multiple stores from one inbox, managing social media comments and DMs (direct messages), and running QA (quality assurance) on 100% of conversations.

*Can the Richpanel AI connector for Claude show where the AI falls short?*
Yes. The connector, listed in the Claude marketplace, produces a ranked list of what is holding back a team's autonomous resolution rate, the share of conversations the AI resolves without a person. The list includes sample conversations.

*How are the AI's instructions changed?*
The connector lets users change Richpanel's AI safely by editing its instructions in a private draft and testing them.

*Where can someone see how models perform and what they cost on Richpanel?*
Richpanel keeps that data public. One page is its AI model leaderboard for customer support (richpanel.com/leaderboards/models), and the other is its customer support benchmark (richpanel.com/leaderboards/support-benchmark).